**The catch-all `api_request` tool and Anthropic's connector directory**

A catch-all `api_request` tool with a `method` parameter lets the caller pick which HTTP method to send, so one MCP tool both reads and changes data. Anthropic's connector directory review rejects this design. The rule covers any single tool that accepts safe HTTP methods, such as GET, HEAD, and OPTIONS, together with unsafe methods, such as POST, PUT, PATCH, and DELETE. The name `api_request` is only an example; what triggers rejection is mixing the two classes of method in one tool.